**`ant` cheat sheet for people management**

*Quick one. CLI subcommands for who's in our Anthropic org and who's been invited?*

The `ant` CLI covers these with two Admin API command groups. Members use `ant beta:organization:users` with `list`, `update` or `remove`, over REST path `/v1/organizations/users`. Invites use `ant beta:organization:invites` with `create`, `list` or `delete`, over `/v1/organizations/invites`.

```bash
ant beta:organization:users list --limit 10
ant beta:organization:invites list
```

One behavior to remember: on the member and invite lists, `--limit` caps the number of results. That differs from most `ant` list commands, where `--limit` sets the page size and `--max-items` does the capping. The first command above therefore returns at most ten members.